An analyst at a dialysis company borrowed the clinical team's Claude API organization, which has HIPAA readiness enabled, for a side project forecasting supply orders. The first request comes back with status `400`:

```json
{
  "type": "error",
  "error": {
    "type": "invalid_request_error",
    "message": "The requested features are not available for HIPAA-configured organizations: code_execution."
  }
}
```

The message lists what the API refused, here `code_execution`, because those features aren't eligible under HIPAA readiness. One fix is to remove the named features from the request and retry.

The forecast, though, depends on the refused feature and doesn't require HIPAA readiness, so it belongs in a separate organization. HIPAA readiness is enforced for the whole organization. The error also isn't a complete filter: a request that succeeds is no proof that the Business Associate Agreement covers its features.